**Widening an agent's access as it proves reliable**

Before giving an agent more access, a developer can look at what it actually does: its model calls, its tool use, and its calls to MCP servers. Reviewing traces of that activity, and expanding access as the agent shows itself to be reliable, is the approach Anthropic advised. It gave this advice on October 14, 2026, when it announced OpenTelemetry traces on the Claude Platform, saying that such tracing is where trust in an agent starts.